**Q: I'm assuming `data_problems_count` in the claude-for-manufacturing pulse record counts every class of problem, 1 through 8. Correct?**

No, it covers fewer classes than that. In the pulse day record, the daily per-site record that the claude-for-manufacturing plugin's `morning-plant-pulse` skill emits, `data_problems_count` holds the count from the numbered data-problems table, and that count covers classes 1–5 and 8. Classes 6 and 7 are outside it. The field is a required integer, so every record carries it, whether or not the day's data was complete. Both sample days in the contract's worked example show the same value:

```yaml
data_problems_count: 6
```

The plugin and this contract are in Anthropic's claude-plugins-official repository.